`[settled]` is one of three tags that the aia-generation skill in Anthropic's claude-for-legal AI governance plugin (ai-governance-legal) applies to citations from model knowledge. It marks stable, well-known statutory and regulatory references that are unlikely to have changed. The skill's examples are GDPR Art. 22 as a concept and the existence of Regulation (EU) 2024/1689 as the EU AI Act. Such citations should still be verified before the assessment is certified, but they have lower priority.